# Code review: a plugin package for Claude for Government

A colleague submitted this package, built by following the general plugins reference. Claude for Government accepts a narrower format than that reference describes, so such a package can still be rejected.

```text
.claude-plugin/plugin.json
.github/workflows/check.yml
.gitignore
Commands/summarize.md
hooks/start.yaml
skills/résumé/SKILL.md
skills/résumé/banner.png
README.md
```

```json
{"name": "Acme Tools", "description": "Agency writing tools"}
```

**Manifest.** `version` is missing, and both `name` and `version` are required. The name is also invalid: it allows lowercase letters, digits, hyphens and underscores, up to 64 characters, starting with a letter or digit. `acme-tools` fits. Choose it carefully, since it is the plugin's identity everywhere it appears. Save the file as UTF-8 without a byte-order mark.

**`.github/`.** Leave it out. Only `.claude-plugin/` and a root `.mcp.json` may start with a dot, and `.gitattributes` would have to go too. `.gitignore` can stay because it is dropped for you, as are `.DS_Store` and `__MACOSX/` folders.

**`Commands/`.** Rename it to `commands/`, because the plugin's content folders are lowercase and case-sensitive. Its `.md` file is the right type, and `agents/` takes `.md` as well.

**`hooks/start.yaml`.** `hooks/` takes `.json` files, and so does `monitors/`.

**`skills/résumé/`.** File and folder names must be ASCII. Rename the folder and keep the `name` in `SKILL.md` matching it.

**`banner.png`.** Remove it. `skills/` takes `.md`, `.txt`, `.json`, `.yaml`, `.yml` and `.csv`. Apart from an optional `icon.png` in `.claude-plugin/`, everything must be UTF-8 text, and any other file type is rejected.

**`README.md`.** This file is accepted at the root.